**So I asked Claude Opus 5.6 for a 3D scene and a few illustrations for a demo, and they're pretty bare. Do I need a giant design brief in the system prompt?**

A short line makes a large difference, and it belongs in the `user` message that requests the work. Claude Opus 5.6 keeps visual tasks such as artifacts, webpages, and 3D scenes simple unless you ask for more. Add this:

```text
Make visuals look better.
```

In Anthropic's testing, the prompt improved most visuals, with illustrations and graphics gaining the most. Budget for the cost: requests used about 15–40 percent more output tokens and took considerably longer to finish.